Triggering behavior for remote MCP tools on the Claude API matches that of any other tool. Triggering refers to when Claude uses a tool, and remote MCP tools are those provided by a third-party server connected through the Anthropic MCP connector API. After the server is connected, its tools follow the ordinary behavior, with no separate set of rules because they are remote.